**Keeping the suspect list short when Claude Cowork drafts an incident review**

An incident review is easier to use when the list of suspects is brief and tied to the event. Claude Cowork produces such a list when the tickets and deploys it pulls are limited by the incident's own timestamps. In practice, the prompt restricts tickets to the impact window and deploys to the prior 24 hours. This prompting step is called setting a time range.